Before rolling a new tool out to her events team, Marguerite wants to know what her colleagues will get back when they ask for help keeping up with Slack. Some will ask once after a holiday, and others want something waiting for them each day.

A Claude Tag catch-up prompt, which is a Slack message addressed to @Claude, always produces the same kind of result: a summary of what was said. The wording decides whether it comes back once or every morning. This message returns a single summary:

```text
@Claude summarize what I missed last week, grouped by topic.
```

This one states a schedule, so the summary repeats each weekday morning:

```text
@Claude every weekday at 9am, post a summary of open threads in this channel and anything that looks like it's waiting on someone.
```

Either can be pasted in any channel Claude is in.